Keeping a high share of cached reads in Claude Code comes down to a few practices that Anthropic recommends: avoid changing models midway by picking one at the outset, do any compacting ahead of a break instead of afterward, and, when working through an API key or cloud provider, turn on the one-hour cache lifetime for lengthy sessions. To check what portion of usage is cached reads, a developer runs this command:

```
/usage
```